To keep long sessions affordable, the developer of a birdwatching identification chat trims old messages, and Claude then lacks the habitat and season details the user gave at the start.

Incremental prompt caching on the Claude Messages API maintains context in an ongoing conversation without repeatedly processing the same information. The app sends the full history and marks the final block of the final message on each turn, shown here in Python:

```python
response = client.messages.create(
    model="claude-opus-5-6",
    max_tokens=1024,
    messages=history + [{"role": "user", "content": [
        {"type": "text", "text": "It had a forked tail.",
         "cache_control": {"type": "ephemeral"}},
    ]}],
)
print(response.usage.model_dump_json())
```

Each request writes only the new assistant and user turns to the cache, reported as `cache_creation_input_tokens`. It reads the conversation up to the previous turn, reported as `cache_read_input_tokens`. Reads depend on the request arriving within the cache lifetime, which is 5 minutes by default.